An IT manager is deciding whether to roll out a Claude Code update. Her staff includes Windows users, people on Claude Desktop, and one researcher who runs dozens of subagents at once. She wants concrete speed figures for each group.

Claude Code 2.1.326 offers three:

- **Windows:** a session's first Bash command is faster by about a second.
- **Claude Desktop:** in new sessions, the first turn no longer waits up to 500 ms for local MCP servers whose tools load on demand, which improves time to first response.
- **Many subagents:** when more than 20 subagents are running, token counts of background agents whose transcript isn't open update every 5 seconds, which improves CPU use.

The researcher should know that the 5-second interval applies only above 20 running subagents, and only to background agents whose transcript isn't open.